Firefox Control is a plugin listed in the Claude marketplace for controlling Mozilla Firefox. It covers three parts of the browser: tabs, browsing history and web content. The listing's one-line summary reads "Control Mozilla Firefox: tabs, history and web content (privacy aware)", so the label "privacy aware" is the listing's own description of the plugin. An "Add to Claude" button appears on the listing.